**Available and Beta: the two statuses of interleaved thinking**

A beta header on Claude Platform opens access to an experimental feature or a new model capability before it joins the standard API. Interleaved thinking, in which Claude reasons about a tool result before it makes the next call or answers, shows how one feature can be standard for most of its supported models and in beta for two of them.

Where a model has Available status, interleaved thinking is part of adaptive thinking and is on by default in the Messages API. Claude Opus 4.5 and Claude Haiku 4.5 follow a different route. Two conditions must hold at once for them to think between tool calls: the request uses extended thinking, and it carries the header `interleaved-thinking-2025-05-14`. Extended thinking without the beta doesn't interleave on these models, and neither does the beta without extended thinking. Extended thinking is deprecated, so this route rests on a deprecated feature.

Which of the two models has Beta status depends on the platform:

| Platform | Models in beta through the Messages API |
| --- | --- |
| Claude Models on Google Cloud (Google managed) | Claude Opus 4.5, Claude Haiku 4.5 |
| Microsoft Foundry (hosted on Anthropic) | Claude Opus 4.5, Claude Haiku 4.5 |
| Microsoft Foundry (hosted on Azure) | Claude Haiku 4.5 |

A developer on Azure-hosted Foundry therefore has one beta model to consider, Claude Haiku 4.5, under the same requirement of extended thinking plus the beta. A developer on either of the other two platforms has Claude Opus 4.5 as well.